Why pick the same bucket twice when enabling the Enterprise Frontier Safeguards beta on Claude Platform on AWS? Two kinds of data need a destination, and both settings must have your bucket. Material your team can open, namely Transcripts and Safety Cases, is directed by **Safety Case and Transcript storage**. Prompts, responses and model reasoning that Anthropic encrypts in its own format are closed to your team regardless of who owns the bucket, and the setting that directs them is **Sealed Safety Data storage**.